Someone who wants to give Claude Code's interrupt key or exit key a different job will find that it can't be done. Interrupt/cancel is hardcoded to Ctrl+C and exit is hardcoded to Ctrl+D, so no entry in `~/.claude/keybindings.json` rebinds them. The same limit covers Caps Lock, which terminal applications never receive, along with Ctrl+H, Ctrl+I, Ctrl+M and Ctrl+[. These seven keys make up Claude Code's reserved shortcuts.